**`GET /v1/messages/batches/{message_batch_id}/results`**

This Claude API endpoint retrieves the results of a Message Batch, a group of requests processed through the Message Batches API. It takes one path parameter, `message_batch_id`, a string that holds the ID of the Message Batch. The HTTP method is GET, and the ID sits between `batches/` and `/results` in the URL:

```bash
curl https://api.anthropic.com/v1/messages/batches/$MESSAGE_BATCH_ID/results \
    -H 'anthropic-version: 2026-10-21' \
    -H "Authorization: Bearer $ANTHROPIC_API_KEY"
```